**Q: I'm trying to understand the bigger economic picture, things like growth, jobs and interest rates. Does the Alpha Vantage plugin for Claude have any of that, or just market prices?**

It has economic data too. The Alpha Vantage MCP Server, listed in the Claude marketplace, provides economic indicators such as GDP (gross domestic product), CPI (the consumer price index), inflation, unemployment, treasury yields and the federal funds rate. For your three interests, GDP speaks to growth, unemployment to jobs, and treasury yields and the federal funds rate to interest rates. CPI and inflation cover prices in the wider economy.